**Arguments of `new McpServer()` and `registerTool()`**

`new McpServer()`, in the Cloudflare Workers example from Anthropic's `build-mcp-server` skill, receives an object with `name` and `version`, then an object with an `instructions` string. `registerTool()` receives three things: the tool name, a config object (`description`, a zod `inputSchema`, and `annotations`), and an async handler that returns text content. In the sample, `upstreamApi` stands for the service being wrapped.

```typescript
server = new McpServer(
  { name: "my-service", version: "0.1.0" },
  { instructions: "Prefer search_items before get_item — IDs aren't guessable." },
);

async init() {
  this.server.registerTool(
    "search_items",
    {
      description: "Search items by keyword. Returns up to `limit` matches.",
      inputSchema: {
        query: z.string().describe("Search keywords"),
        limit: z.number().int().min(1).max(50).default(10),
      },
      annotations: { readOnlyHint: true },
    },
    async ({ query, limit }) => {
      const results = await upstreamApi.search(query, limit);
      return { content: [{ type: "text", text: JSON.stringify(results, null, 2) }] };
    },
  );
}
```